**The unified Claude experience and app tool testing**

The unified Claude experience combines chat and Cowork, and it is where a developer tests app tools, the tools that an MCP App registers in its view so that Claude can change what the app shows. The test runs on the web, in a new conversation. On Team and Enterprise plans, an Owner or Primary Owner controls the experience with the **Chat and Cowork unified** setting in **Organization settings > Capabilities**. An account whose message box offers a choice between **Chat** and **Cowork** doesn't have the unified experience.